**Note to a new teammate: your first environment and repository session**

Welcome. Our Claude Managed Agents setup takes two requests before an agent is working on code, assuming the agent already exists. The feature is in beta, and the Python and TypeScript SDKs add the `anthropic-beta: managed-agents-2026-04-01` header for you on `client.beta.environments.*` and `client.beta.sessions.*` calls.

First comes the environment, made with `client.beta.environments.create`:

```json
{
  "name": "repo-work",
  "description": "Sessions that work on our repository",
  "config": {
    "type": "cloud",
    "networking": { "type": "unrestricted" },
    "packages": { }
  },
  "metadata": { "team": "platform" }
}
```

You must supply `name`, while `description` is an optional string and `metadata` holds key-value pairs. Inside `config`, the alternative to `cloud` is `self_hosted`, and the alternative to `unrestricted` networking is `limited`. Look at the SDK types before using `networking`, since it is a union. `packages` is an object in the same block.

Second is the session, made with `client.beta.sessions.create`. When you list a `github_repository` under `resources`, decide what code the agent should see through its `checkout` field. Write `{ "type": "branch", "name": "main" }` for a branch, or `{ "type": "commit", "sha": "..." }` for one exact commit. Skip the field and you get the repository's default branch.

You can also put the task in that same request. The optional `initial_events` array sends events at creation and starts the agent loop without a further call. It holds at most 50 events, and they are validated all-or-nothing, so check every entry before sending.